**Can I hook up my event listeners the moment the Zoom Virtual Agent script is on the page, or is there something to wait for?**

There is something to wait for. In the lifecycle described by the virtual-agent skill of the Zoom plugin for Claude, the host app, meaning the web or mobile application that embeds the SDK snippet, first waits for the Zoom Campaign SDK (`zcc-sdk.js`) to be ready and only then registers its event callbacks. The skill words step three as "Wait for readiness, then register event callbacks." Step four follows it: the app starts or shows the engagement with `open` or `show`. The resulting order is readiness, then callbacks, then `open` or `show`.